Credential re-resolution in Claude Managed Agents (beta, header `managed-agents-2026-04-01`) is the periodic process that keeps sessions current with their vaults, the stored collections of third-party credentials for end users. It happens both during a session and during the vault lifecycle. As a result, rotating, archiving or deleting a credential takes effect in sessions that are already running, and those sessions do not need a restart.